**Reference articles have to live in the system prompt for Claude to be grounded in them, correct?**

No. Anthropic's IT support example grounds Claude in a knowledge base with the entries placed directly in the user message. One user prompt carries the role, the entries and the response format together. The entries sit inside `<kb>` tags, and a short sentence introduces them.

The user message begins like this, trimmed here to one of its two entries:

```text
You're our IT Support AI that draws on knowledge base data. Here are entries from your knowledge base:

<kb>
  <entry>
    <id>2</id>
    <title>Connect to VPN</title>
    <content>1. Install GlobalProtect from software center
2. Open GlobalProtect, enter "vpn.ourcompany.com"
3. Use AD credentials to log in</content>
  </entry>
</kb>
```

Below the closing `</kb>` tag, the same message continues with the check-first rule and the reply template.